A travel app asks Claude whether it is raining at the destination today, what a ticket currently costs, and which bookings the app's database holds. The first two facts are fresh and lie outside the training data, and the third is specific to the developer's system. None can be produced from text alone. Each has to be fetched by a tool, so the Claude API feature this app needs is tool use.